Owner and Primary Owner are the two Claude Enterprise roles that qualify a person to set up customer-managed encryption keys (CMEK) with AWS KMS. The Claude Platform counterpart is Organization Admin. Holding the role covers only the personal requirement. The organization also needs CMEK turned on, the Compliance API on, and Anthropic's approval for Access Transparency.